**Agent Proxy and Claude Tag gateway tokens**

Agent Proxy is the component that attaches the identity token to requests Claude Tag sends to a gateway. A gateway is a service your organization runs between Claude and its internal systems, and each request to it carries a signed token naming the organization and the agent. Agent Proxy adds that token at the network boundary, which lies outside the sandbox.